Every morning a cycling route app copies freshly written trail descriptions from a finished bulk Claude job into its own database. The developer likes a tidy job history, but he assumed that completed jobs were locked for about a month, so he scheduled cleanup weeks into the future.

No such lock exists in the Message Batches API, the Claude Platform feature for processing many Messages requests asynchronously. The 29 days counted from batch creation are an upper limit on how long request and response data is stored. They are not a minimum wait. Once processing is over, a batch can be deleted at any time:

```
DELETE /v1/messages/batches/{batch_id}
```

His import script can make this call right after it has saved the descriptions, and the delayed cleanup task can go. The one exception is a batch still in progress, which must be canceled before it can be deleted.